# Code review: upgrading a service to Anthropic TypeScript SDK 1.19.0

The pull request moves a service to version 1.19.0 (2026-12-09). The service reads beta user profiles and runs the session tool runner.

```ts
const profileBeta = "user-profiles-2026-09-04";
const ref = profile.external_id;
const onboarded = profile.external_user_onboarded_at;
const grants = profile.trust_grants;
const runnerOptions = {}; // calls from different threads should overlap
```

**Lines 2 to 4: removed fields.** Version 1.18.0 (2026-12-07) took all three out of beta user profiles, along with the `trust_grants` type. Use the replacements:

```ts
const ref = profile.external_user_details.reference_id;
const onboarded = profile.external_user_details.onboarded_at;
const programs = profile.programs;
```

**Line 1: older format.** This beta value, like `user-profiles-2026-08-18`, makes the API return the older format, which the types introduced in 1.18.0 do not describe. Remove it.

**Planned follow-up on `policy_attestations`.** The calls that read or write this field must pass `platform-efs-attestation-2026-11-05`. Each value is an object, and null withdraws it, so null should be written only on purpose. The eligibility list methods need no such argument, since they send that beta value on their own.

**Line 5: the comment is wrong.** With no setting, calls run one at a time. The `maxConcurrentCalls` option, added in 1.16.0 (2026-12-01) to the session tool runner and the environment worker, lets calls of different session threads run concurrently when it is above 1. Setting `null` removes the limit.

```ts
const runnerOptions = { maxConcurrentCalls: 3 };
```

**Optional.** Version 1.19.0 added support for using the client's error classes as types, so error handlers can name them in annotations. It also added support for importing `package.json` from each package.